**We've parsed `tool_use` blocks for ages. Do calls coming from Claude's scripts need a second parser?**

Your existing one already reads the fields it needs. With programmatic tool calling on the Claude API (Claude calling your tools from code execution, version `code_execution_20260120` or later), the block has the same `type`, `id`, `name` and `input` fields as a direct call:

```json
{
  "type": "tool_use",
  "id": "toolu_def456",
  "name": "query_database",
  "input": { "sql": "<sql>" },
  "caller": {
    "type": "code_execution_20260120",
    "tool_id": "srvtoolu_abc123"
  }
}
```

What marks it as programmatic is `caller`; a direct call shows `{"type": "direct"}` there. Do read that field, because the request that answers a pending programmatic call must carry the container ID or the API rejects it.